A logistics company runs an internal dispatch assistant on Claude in Microsoft Foundry. Its platform team keeps passing a shared key between developers and wants access to follow the company's existing Azure identities and roles.

Microsoft Entra ID authentication fits this need. It is one of the two authentication methods for Claude in Microsoft Foundry, the other being API keys, and it lets the team control access through Azure role-based access control (RBAC) while tying into the organization's identity management.

Setup has three steps. The team first turns on Entra ID authentication for the Foundry resource. The application then gets an access token from Entra ID. Finally, it sends that token with each request to `https://{resource}.services.ai.azure.com/anthropic/v1/*` in this header:

```text
Authorization: Bearer {TOKEN}
```